# Reading the code: how the Managed Agents reference loop survives failures

The simple Python streaming loop for Claude Managed Agents custom tools (tools that your code executes) stops when a tool raises an error or a send fails, and it has no handling for dropped streams or restarts. Anthropic's reference custom tool loop covers each case. Two excerpts show part of the approach.

First, the send helper retries:

```python
sessions = AsyncAnthropic(max_retries=10).beta.sessions

async def send(event) -> None:
    while True:
        try:
            await sessions.events.send(session.id, events=[event])
            return
        except APIError as error:
            status = getattr(error, "status_code", None) or 500
            if status in (401, 403):
                raise
            if status < 500 and status not in (408, 409, 429):
                print(f"Send refused, so dropping it: {error}")
                return
            print(f"Send failed, retrying in 10 seconds: {error}")
            await asyncio.sleep(10)
```

A 401 or 403 is raised. Other statuses below 500 are dropped, except 408, 409 and 429, which are retried after 10 seconds along with server errors.

Second, a tool failure becomes a result:

```python
is_error = False
try:
    text = await call_tool(call.name, call.input)
except Exception as error:
    text, is_error = f"Tool failed: {error}", True
```

The text is then sent in a `user.custom_tool_result` event with the `is_error` flag. Note the `await`: the developer-written `call_tool` and its companion `approved_by_user` are `async` functions here, whereas the simple loop uses synchronous versions. The reference loop answers calls side by side, so several can be in progress together.

Reconnects and restarts work because each call's state is kept from the session's own events. The reference loop also handles a subtler fault of the simple one: when an interrupt closes a call before its tool starts, such as during an approval prompt, the simple loop runs the tool anyway.